**Start date and null cases for connector file counts**

`connector_file_download_count` and `connector_file_upload_count`, the counts of a user's completed connector file transfers in List User Activity (`GET /v1/organizations/analytics/users`), are counted from 2026-12-14. A date range that starts earlier covers only the days since. Both fields are null when:

- the organization has a customer-managed encryption key
- the row is filtered by project
- no covered day was measured
- the value cannot be read for the request

This beta Claude API endpoint is for Claude Enterprise plans and requires the `read:analytics` scope.